The maintainers of a large monorepo at a mapping company keep their instructions in `AGENTS.md` files. Their administrator, Carlos, is about to tighten Claude Code's managed settings and hesitates, having heard that `AGENTS.md` support is itself implemented as a mod, code that runs inside Claude Code.

He can proceed. `AGENTS.md` support is one of the mods built into Claude Code, and built-in mods aren't affected by the four settings that limit other mods: `allowManagedModsOnly`, `allowManagedHooksOnly`, `disableAllHooks`, and `disableSideloadFlags`. Even `disableAllHooks`, which in managed settings stops the mods in every installed plugin, leaves the built-in ones running.

The reverse also holds. If Carlos ever wants a built-in mod turned off, none of those four settings will do it. Each built-in mod has its own switch, and he would use that.